A data engineer named Tomasz has been using Claude Code for a week when a colleague asks whether his requests actually pass through the company proxy. He has no idea, and he'd rather not trace network traffic to find out.

Claude Code answers this in its `/status` command. The company proxy is an LLM gateway, a service between Claude Code and the model provider, and Claude Code reaches it through a gateway address. Inside a session, Tomasz runs:

```
/status
```

The menu opens on the **Status** tab. He looks for the line labelled `Anthropic base URL`, which is displayed only when a gateway address has been set. In his session the line is missing, so Claude Code isn't pointed at the gateway. He needs to configure it himself, using the base URL and credential from his gateway team.